**What to keep and what to drop after an agent finishes an item**

Once a ticket is closed, its full classification output, knowledge base search results and complete drafted reply no longer help a Claude agent handle the next ticket, so they should leave the context. What is worth carrying forward is small: that the ticket was resolved, its category and its priority. A human support agent works the same way, resolving a case, documenting it briefly and moving on. The November 24, 2025 Claude Cookbook tutorial on context compaction with the Anthropic Python SDK calls these retained notes completion summaries.